Because the deprecated `title` field on `claude_artifact_published` is no longer populated, recovering a Code Artifact's title from Compliance API activity takes a second lookup. A `cart_` prefix on `claude_published_artifact_id` identifies a Code Artifact. Its title is the `name` of the `versions` entry that matches `claude_artifact_version_id` by `id`, found through List Code Artifacts. The lookup fails after the artifact is deleted or the version stops being retained, and getting the version id back as the `name` signals that the title is no longer kept.